A technical co-founder is picking both a language model and a cloud provider for a consumer chat product, and she wants to see how another team weighed the two decisions together. BrainLogic faced that choice when it built Zapia, its AI shopping and support assistant for Latin American messaging apps, and it settled on Claude running on Google Cloud. According to Anthropic's case study, two sets of strengths made the pairing the right fit. On the model side, Claude offered robust multilingual support and advanced reasoning. On the infrastructure side, Google Cloud offered scalability, flexibility and reliability. The case study credits the combination of the two, model and platform, as the reason BrainLogic chose them for its AI-driven platform.